**I'm matching report rows against our list of valid cost codes. Is every non-empty value guaranteed to be one we defined?**

No. In a Usage and Cost Analytics API report grouped by `tags.claude_apps`, for example `tags.claude_apps[cost_code]`, a value can start with `anthropic:unknown`. Such a value isn't one of the tag's own values, so it won't match your list of cost codes. Check for that prefix and route those rows separately in your matching logic.

The considerations that apply to a report by project tag also apply to reports with chat and session tags, so account for those as well. This reporting is in beta for eligible Claude Enterprise organizations.